A web app written in TypeScript and a .NET worker written in C# can both reach Claude Models on Google Cloud (Anthropic managed), and each language installs a package made for this offering. For the C# worker, run `dotnet add package Anthropic.GoogleCloud`, then use `AnthropicGoogleCloudClient`. For the TypeScript app, run `npm install @anthropic-ai/google-cloud-sdk`, then use `AnthropicGoogleCloud`. Only the C# class name ends in `Client`. The SDK client is in beta for both languages.